Priya, a frontend developer at a travel booking company, uses a Claude Code skill to generate new React components. Each time it finishes, she runs the linter herself and asks Claude to fix what it finds. She wants that step to happen without asking.

The fix is an embedded verification loop, a check that fires automatically as part of the skill that produces the work. Its simplest form is one line appended to the body of the producing skill's SKILL.md. In Delba de Oliveira's July 22, 2026 article "Building verification loops in Claude Code with skills," the example `scaffold-component` skill ends this way:

```
After creating the component file, run eslint on it and
address any errors before reporting completion.
```

The lint check belongs to this one workflow, so it lives inside it. Priya can embed it because she wrote the skill herself and can edit the file.